Four SWE-bench Pro problems could not be used once grading containers were limited to internal package mirrors: one has a test that depends on a live website, and three have reference solutions that fail under the restriction. Anthropic's runs of Claude Opus 5.5 and Claude Sonnet 5.5 used this restricted version of the benchmark. That is why their cost and score comparisons are counted over 478 problems instead of the full 482 in Anthropic's subset.